An unknown `display` value is the reason Claude gives for rejecting `"updates"` when the request omits `thinking-display-updates-2026-08-18`. Sending that beta fixes it on Claude Opus 5.5, Opus 5.6, Fable 5, Fable 5.1, Fable 5.2, Mythos 5.1, Mythos 5.2, Sonnet 5.6 and Sonnet 5.5 (with adaptive thinking). Microsoft Foundry, Vertex AI, Amazon Bedrock, Claude Platform on AWS and the Claude API each have it in beta, and the setting in full is `thinking.display: "updates"`.